Luis writes shell scripts for a city transit office that reaches Claude through AWS. His nightly job loops over rider comments and calls the model once per comment, and he wants one command that hands over the whole set.

The Message Batches API accepts up to 100,000 Messages API requests in one call and begins processing immediately. On Claude Platform on AWS, the curl command is:

```bash
curl https://aws-external-anthropic.$AWS_REGION.api.aws/v1/messages/batches \
    -H 'Content-Type: application/json' \
    -H 'anthropic-version: 2026-10-21' \
    --aws-sigv4 "aws:amz:$AWS_REGION:aws-external-anthropic" \
    --user "$AWS_ACCESS_KEY_ID:$AWS_SECRET_ACCESS_KEY" \
    -H "x-amz-security-token: $AWS_SESSION_TOKEN" \
    -H "anthropic-workspace-id: $ANTHROPIC_AWS_WORKSPACE_ID" \
    -d '{"requests": [...]}'
```

The region appears twice, in the hostname and in the SigV4 signing string. Luis fills `requests` with one object per comment, each holding a unique `custom_id` and a `params` object of Messages API parameters. A batch can take up to 24 hours to complete.